**Q: I already have a Zod tool I use with `toolRunner`. I'm guessing I can drop it into the self-hosted environment worker and remove a built-in tool too?**

Yes to both. In the Anthropic TypeScript SDK, `client.beta.environments.work.worker(...)` accepts the same tool type as `client.beta.messages.toolRunner`, so the default tools can be filtered or extended. The `tools` option is a factory, called once per claimed session with that session's tool context. This example drops `grep` from the default toolset and adds a custom tool:

```ts
import { betaZodTool } from "@anthropic-ai/sdk/helpers/beta/zod";
import { betaAgentToolset20260401 } from "@anthropic-ai/sdk/tools/agent-toolset/node";

client.beta.environments.work.worker({
  // ...
  tools: (ctx) => [...betaAgentToolset20260401(ctx).filter((t) => t.name !== "grep"), myZodTool],
});
```

Here `ctx` is the per-session tool context and `myZodTool` stands for your own tool.